A library catalogue app in Java should let Claude search its holdings, and the developer would like to describe the search input as an ordinary class and skip writing a call-and-reply loop.

The Claude Java SDK's beta tool runner handles that loop. `BetaRunnableTool.of` pairs an input class with a function. `@JsonClassDescription` annotates the class and `@JsonPropertyDescription` its fields. The tool is attached with `.addTool`, and iterating the `BetaToolRunner` yields `BetaMessage` objects. This example uses Claude Opus 5.6.

```java
@JsonClassDescription("Search documents for relevant information")
static class SearchDocuments {
    @JsonPropertyDescription("Search query")
    public String query;
}

BetaRunnableTool searchDocuments = BetaRunnableTool.of(SearchDocuments.class, input -> {
    return BetaToolResultBlockParam.Content.ofBlocks(List.of(
        BetaToolResultBlockParam.Content.Block.ofText(
            BetaTextBlockParam.builder().text("...").build())));
});

void main() {
    AnthropicClient client = AnthropicOkHttpClient.fromEnv();

    BetaToolRunner runner = client.beta()
        .messages()
        .toolRunner(MessageCreateParams.builder()
            .model(Model.CLAUDE_OPUS_5_6)
            .maxTokens(1024)
            .addUserMessage("Search for books about tide pools")
            .addTool(searchDocuments)
            .build());

    for (BetaMessage message : runner) {
        IO.println(message);
    }
}
```